Non-PDF documents uploaded to Claude, such as DOCX, ODT or EPUB files, are handled through text extraction only. If one of these files contains embedded images, Claude won't be able to read or interpret them. The written content comes through, while pictures placed inside the document are not available to Claude.